Before approving a trial of a prompt-based app builder, a finance director asks his analyst for one number: how much development time could it save? For Spring.new, a platform that turns natural language prompts into custom business applications using Claude on Google Cloud's Vertex AI, Anthropic's customer story gives a range. It says Spring.new achieves 95-99% time savings on R&D projects with Claude. The same list of key results adds that the platform enables business users to build production-ready tools independently. The analyst can report both points, noting that the 95-99% figure refers to R&D projects and that it is the customer story's claim about Spring.new's results.